**Capping what an agent session can spend**

Marcus runs long agent sessions on Claude Managed Agents from a C# scheduler. To control cost, he wrote a watchdog that tallies usage and stops a session that runs too expensive.

Version 12.40.0 (2026-08-07) of the Anthropic C# SDK added support for session budgets, the feature that fits his goal. A Managed Agents budget's amount is in cents, so "500" means $5. Marcus upgrades to 12.40.0 or later and converts his dollar limits to cents.

The same release added support for the advisor tool, pinned inference location and skills auto-loading from GitHub. Version 12.42.0 (2026-08-19) followed with Managed Agents web search config and self-hosted sandbox memory, so a team that wants all six additions needs 12.42.0 or later.